`_browser_state` (TypeScript: `browserState`) is the state report method that every browser toolset driver needs. A driver is your subclass of `BetaAbstractBrowserToolset20260801`, in beta in the Claude Python and TypeScript SDKs. The method returns the open tabs and what changed since the last report. Anthropic's advanced example driver, `MyBrowser`, implements it next to `navigate`, `screenshot` and `left_click`. That driver relies on `backend`, which stands for a wrapper you write around a browser automation library such as Playwright.

```python
class MyBrowser(BetaAbstractBrowserToolset20260801):
    def _browser_state(self, context: BetaToolsetCallContext) -> BetaBrowserState:
        ...
```